`claude-haiku-4-5-20251001` is the Claude API model ID for a Claude Haiku 4.5 snapshot. Read left to right, it gives the name (`haiku`), the major version (`4`), the minor version (`5`) and the snapshot date (`20251001`, written as year, month and day). Claude models from before the 4.6 generation use this structure on the Claude API:

```text
claude-{name}-{major}-{minor}-{YYYYMMDD}
```

The 4.6 generation and later use IDs without a date.